**Withdrawing an invitation versus removing a member**

Taking back access offered to someone in a Claude Console organization depends on whether they accepted. A person who has joined is a member and is removed with `users.remove()`; trying to delete their invite fails with HTTP 400. While the invite still has the status `"pending"`, which `invites.retrieve()` reports, the Admin API call to use is `invites.delete()`. These methods sit under `client.beta.organization` in version 1.1.0 and later of the `anthropic` Python SDK.

```python
status = client.beta.organization.invites.retrieve(invite.id).status
if status == "pending":
    client.beta.organization.invites.delete(invite.id)
```